To stop a dead branch from narrowing to `never` when the TypeScript compiler `tsc` runs in strict mode, the translation of toml 0.10.2 has to give the variable `t` an explicit declaration:

```ts
Array<string|number|(string|number)[]>
```

This requirement was attached to the `encoder.py:260` inventory row by skeptic round 1, the audit whose notes are kept as `examples/run1-toml/audit-notes.md` in Anthropic's code-migration-kit-with-claude-code repository.